`POST /v1/organizations/users/{user_id}/sign_out`, the beta Admin API endpoint that signs out a Claude Enterprise member, reports key and lookup problems with three statuses. It returns 401 when the key is missing, invalid, or deleted, or when it was created for a parent organization and isn't bound to one organization. It returns 403 when the key lacks the `write:members` scope. It returns 404 when no member with that ID is in your organization.